A logistics company on a Claude Enterprise plan has a developer, Hana, who wants Claude to reorder the stops on a delivery route that her MCP App displays. She doesn't know where to try it, and her message box offers a choice of **Chat** or **Cowork**.

Hana's route actions are app tools, which are tools registered in the app's rendered UI so that Claude can change what is on screen. They should be tested in Claude on the web, in a conversation with the unified Claude experience, which combines chat and Cowork. A message box that offers the **Chat** or **Cowork** choice means that the account doesn't have that experience.

On Team and Enterprise plans, an Owner or Primary Owner controls it. Hana asks one of them about the **Chat and Cowork unified** setting in **Organization settings > Capabilities**. App tools aren't available in every organization or conversation.